**Telling a real eval gain from an overfit one**

A score can rise simply because a Claude-powered app was tuned to the very cases it is scored on. To rule this out when iterating against an eval (hill-climbing), divide the cases in two. Whoever analyzes failures and proposes changes sees transcripts from the train cases alone. The other cases supply the reported number and never shape an edit. That untouched portion is the held-out test split, and nothing else protects the credibility of the result.